Midway through a session, the maker of a newsletter publishing tool takes away the agent's ability to send an issue. One send is still awaiting an editor's confirmation, and the session then becomes active although nobody sent it an event.

This is expected in Claude Managed Agents (beta) with async tools, where tool calls come from scripts that the agent starts. On the primary thread, you can update the agent's tools and remove the tool of a call that waits on you. The server then closes that call. Its script receives the error and carries on, so the session can go `running` with no event from you.

The close isn't always immediate. It can wait until the thread next runs, such as after your next `user.message`. If the editor confirms during that gap, the confirmation doesn't allow the call.